**`/etc/claude-desktop-ssh.new`: the replacement settings folder for Claude Desktop SSH hosts**

`/etc/claude-desktop-ssh.new` is the fresh folder that an administrator builds beside `/etc/claude-desktop-ssh` on a host used for Claude Desktop SSH remote sessions, and then swaps in for the old one. It is the repair when the card `Couldn't start Claude Code on <host>` appears and another account may have been able to change what the settings folder holds. All of the commands run as root in a terminal on the host. The warning about lost turns applies to this repair too, so read it before running anything.